# Meeting notes: adding zero data retention to a Claude-based platform

**Topic:** what the team must do to offer zero data retention (ZDR) to end customers, the people and companies who use Claude through our platform.

**1. Where ZDR sits in the setup.** The engineering lead summarized the three steps for Claude API user profiles, the feature that lets Anthropic distinguish one end customer's traffic from another's. First, each end customer gets a profile whose ID is sent on all of their requests. Second, we confirm that end customer requests carry an ID. The third step applies only to organizations that offer ZDR in promptable offerings on certain models. It can begin while the first two are unfinished, so nobody is blocked.

**2. Order within the ZDR step.** A product manager proposed starting by dividing traffic into workspaces. The lead corrected the sequence: we accept the terms that cover end customer traffic, and after that we check eligibility and split traffic into workspaces.

**3. Who decides eligibility.** Two routes exist. On one, we check which end customers qualify. On the other, end customers apply to Anthropic for ZDR and we do no checking. That second route is ours only if Anthropic has told us so, and it has not, so we plan to run the checks.

**4. Cloud traffic.** One product line reaches Claude through a cloud platform. User profiles can be used there, with separate setup guidance. Before planning any ZDR offer for that line, we have to ask our account team whether it is possible.

**Actions:** accept the terms, put the cloud question to the account team, and continue profile work.